A food-truck owner has connected a card payments tool that holds no stock data to Anthropic's Small Business plugin and wonders which first run he will get.

The `smb-onboard` checklist picks the prove-value recipe by connector category, whichever connector fills it:

1. Any accounting ledger or payments/point-of-sale connector: `cash-flow-snapshot`.
2. Any CRM: `lead-triage`, which ranks open leads and recommends today's callbacks; nothing is written back.
3. A storefront or point-of-sale connector holding orders and stock: `inventory-planner`.
4. Any mail connector: search for unread invoice-related emails and surface the top 3.
5. Calendar: `business-pulse`.
6. Desktop only: walk through Desktop folder setup and create the recommended structure.

A payments-only connector with no stock data belongs under rung 1, so the food-truck owner gets `cash-flow-snapshot`, not `inventory-planner`.